A developer at a fitness studio has a Linux program that captures live class video. It behaves with small pictures, but when large frames arrive, it crashes.

The Zoom plugin, a partner-built Claude plugin in the anthropics/knowledge-work-plugins repository, covers this in the memory part of its troubleshooting guide for the Zoom Video SDK on Linux. For crashes with large video frames, the guide says to switch raw video data to heap memory mode. The setting is one field on the initialization parameters:

```cpp
init_params.videoRawDataMemoryMode = ZoomVideoSDKRawDataMemoryModeHeap;
```

The field is `videoRawDataMemoryMode`, and the value is `ZoomVideoSDKRawDataMemoryModeHeap`. The same guide lists "Using heap memory mode" among the items on its quick diagnostic checklist, so he can treat it as a setting to confirm whenever the app misbehaves.